To raise or lower how much of the organization's usage balance Claude can consume in Slack each month, an admin changes the spend limit for Claude Tag (Team and Enterprise plans). Once Claude Tag has launched, that change is made at `claude.ai/admin-settings/usage/claude-tag`, a different address from the main admin page at `claude.ai/admin-settings/claude-tag`. The same usage address is where a first limit is set when setup included the **Buy usage credits** step, because the launch step then shows no spend limit picker.